**Q: How do I send and receive a state change in a Zoom App using only the SDK's messaging?**

Follow the SDK messaging pattern from the Zoom plugin's Collaborative Apps guide in Anthropic's knowledge-work-plugins repository. First await `zoomSdk.connect()`. To send, turn the change into a JSON string and pass it as `payload` to `zoomSdk.postMessage()`. To receive, listen for `onMessage` and parse `event.payload` back into an object:

```javascript
await zoomSdk.connect();

// Send state change
await zoomSdk.postMessage({
  payload: JSON.stringify({ type: 'vote', option: 'A' })
});

// Receive state changes
zoomSdk.addEventListener('onMessage', (event) => {
  const data = JSON.parse(event.payload);
  applyChange(data);
});
```

Here the parsed data is handed to `applyChange`, which stands for the app's handling of the incoming change.